`text_editor_20250728`, `web_fetch_20250910` and `code-execution-2025-08-26` are the identifiers of three tools that the Anthropic C# SDK added support for in version 0.1.0, released on 2025-10-27. That release also added support for Search Result Content Blocks and for Documents in tool results. All five items were listed a second time under version 12.0.0 on 2025-12-10.